None of the data about Jordan and Casey Miller came out of a CRM, portfolio platform or any other connected tool, and none of it should ever be written into one. The couple's names, the dollar amounts and the dates are all illustrative. This warning is printed at the top of `miller-demo.md`, the sample client prep document in the onboarding skill of the Claude for Financial Advisors plugin from Anthropic.